**Worked example: disabling a CMEK key for an afternoon**

A team on the Claude API uses customer-managed encryption keys (CMEK), so its workspace data is protected by a key in its own key management service (KMS). The team wants to see how its application behaves when the key is off. Its organization has organization webhooks, which are in beta.

**13:00.** An engineer disables the key. This moves it from the in use state, where Claude reads and writes data, toward the unavailable state, where requests fail.

**13:00 to 14:00.** The change can need as much as 1 hour to apply, so some in-flight requests might still succeed. Revoking Anthropic's access instead would follow the same timing. The organization can receive a webhook event after the key is disabled, though some cases send none.

**About 14:00.** Requests fail. By roughly this time Anthropic can no longer decrypt data under the key.

**16:00.** The engineer re-enables the key. It returns to in use, and access to the protected data comes back. Another webhook event can report that the key works again.

**Afterward.** The requests that failed during the afternoon aren't retried, so the team resends the ones it needs. Retention periods were never paused, and the disabled hours count toward them.

Had the engineer deleted the key at 16:00 instead, it would have gone from unavailable to deleted, the state in which Anthropic can't recover the data.